Priyanka's Python research assistant for a city planning office sorts search results in three different places, each with its own pasted call to Claude. She wants the sorting to happen once, on every search.

The Claude Academy course "Claude with Amazon Bedrock" structures this as LLM-based re-ranking, where Claude reorders results by relevance, contained in a single Python function:

```python
def reranker_fn(docs, query_text, k):
```

The retriever, the component that runs the search, calls `reranker_fn` automatically after the initial hybrid search (vector plus BM25). The function takes three arguments, `docs`, `query_text` and `k`. It formats the documents with their IDs, builds a prompt containing the user's question and those documents, gets Claude's response and returns the parsed document IDs. Priyanka moves her logic into this function and deletes the pasted calls. Each search now includes the wait for Claude's response.